**Continuing a Claude Code turn from a hook without a hook error**

When a Stop hook or a SubagentStop hook has something to tell Claude and the turn should continue, the hook can pass that feedback along without it being marked as a hook error. The mechanism is to return `additionalContext` under `hookSpecificOutput`, written `hookSpecificOutput.additionalContext`. Claude Code enabled this for those two hook types in release 2.1.163 on June 4, 2026.